**Hosts for installing and updating Claude Code natively**

Running Claude Code's native installer, letting the native auto-updater work, checking for a newer version, and downloading plugin executables all depend on `downloads.claude.ai`. Machines on a version earlier than 2.1.116 need `storage.googleapis.com` for the native installer and auto-updater. Apart from that version-specific use, the install counts and metadata that the `/plugin` command shows for plugins come from `storage.googleapis.com`.